**Anthropic's sample JSON evaluation, field by field**

Anthropic's sample evaluation for an Agent Skill is a JSON object. `skills` names the Skill, `query` holds the task, `files` lists input files, and `expected_behavior` is a simple rubric.

```json
{
  "skills": ["pdf-processing"],
  "query": "Extract all text from this PDF file and save it to output.txt",
  "files": ["test-files/document.pdf"],
  "expected_behavior": [
    "Successfully reads the PDF file using an appropriate PDF processing library or command-line tool",
    "Extracts text content from all pages in the document without missing any pages",
    "Saves the extracted text to a file named output.txt in a clear, readable format"
  ]
}
```

There is currently no built-in way to run such evaluations.